**Q: The cookbook's support-ticket agent compacts at 5,000 tokens. That seems tiny next to a 200k window. Why so low?**

The low value makes compaction trigger automatically after several tickets rather than at the 100,000-token default. The Claude Cookbook's compaction tutorial (November 24, 2025) set `context_token_threshold` to 5000 inside the `compaction_control` parameter of the Anthropic Python SDK tool runner, which replaces the history with a summary once that count is exceeded.

That lets Claude keep completion summaries (tickets resolved, categories, outcomes), discard detailed tool results such as full knowledge base articles, complete classifications and drafted response text, and start fresh on the next batch. It mirrors a human support agent who resolves a ticket, documents it briefly and moves on. On Opus 4.6, server-side compaction is recommended instead.